A solo product manager at an education company has access to several Claude products and is unsure which to open when an idea is still vague and which to use once it is settled. Jess Yan, who manages Claude Managed Agents, says her own workflow splits cleanly across the products. For open-ended research and discovery, the murky early-stage exploration where she wants an ongoing conversation, she uses Claude and Claude Cowork. Once she has greater clarity on the "job to be done," meaning the specific task to solve, she switches to Claude Code to write and ship a custom agent for it, built on Managed Agents, a suite of composable APIs for cloud-hosted agents. She describes this in "Product development in the agentic era."